**Triggering `schema_enforcement_failed` on purpose**

`schema_enforcement_failed`, the Claude API stop reason for structured output that misses its schema on models later than Claude 5.5, can be produced deliberately for testing. Send this raw JSON schema with a short prompt to a model that returns the stop reason. Each object must hold another one, so no JSON can match. Set `max_tokens` (Java, PHP: `maxTokens`; C#, Go: `MaxTokens`) to at least 1,024, or the request can stop at that limit first.

```json
{
  "type": "object",
  "properties": {
    "next": { "$ref": "#" }
  },
  "required": ["next"],
  "additionalProperties": false
}
```